**Q: How long is the ip-legal onboarding interview, and what should I have ready?**

The scripted opening of the cold-start interview, in the ip-legal plugin of Anthropic's claude-for-legal repository, says it takes about ten to fifteen minutes. It starts with a few questions asked in batches. After that, you're asked to point to practice documents you already have: your portfolio list, brand guidelines, cease-and-desist (C&D) template and open source (OSS) policy. The purpose is to extract your positions from those documents instead of making you re-type them. The opening explains that, before drafting anything, running a clearance or touching your portfolio, the assistant wants to learn your practice-area mix, enforcement posture, approval chain and deal-breakers rather than generic best practices.